**Standardizing on one fallback beta string**

*Two teams here use refusal fallbacks with `claude-fable-5-2` on the Claude API. One passes an array of models, the other passes `"default"`. Can our shared TypeScript config hold a single beta value?*

Yes: `server-side-fallback-2026-07-01`. The beta `fallbacks` parameter, which re-runs a declined request on another model, comes in two forms, and that value works for both:

| Form | `server-side-fallback-2026-06-01` | `server-side-fallback-2026-07-01` |
|---|---|---|
| `fallbacks: [{ model: "claude-opus-4-8" }]` | works | works |
| `fallbacks: "default"` | not enough | works |

The June value would serve only the array team. Copy the string exactly into `betas` on `client.beta.messages.create`, since any other `server-side-fallback-*` value returns a 400.